**Checking the result after pinning a Plugin version**

After changing a Plugin's served version through the Claude Enterprise Plugins API, the HTTP 200 response shows the Plugin's state. Look at `served_version_id` for the version members are served, `served_version_pinned` for the pin, and `latest_version_id` for comparison. The body also holds `content_scan`, `components`, `owner` and `marketplace_id`, among other fields, and has `"type": "plugin"`. This response of Update Plugin (`POST /v1/organizations/plugins/{plugin_id}`) is a `BetaPlugin` object.